**Q: New to Felt here. Can Claude change how a map looks and mark things on it, or does it just crunch the data?**

Claude can do both through the Felt MCP server, which is offered as the Felt Maps plugin on the Claude marketplace. Felt is a GIS platform for interactive maps. According to the plugin's listing, the server lets Claude build map layers and style them with Felt Style Language, abbreviated FSL. For marking things, Claude can manage annotations such as pins and polygons. The listing also says that Claude can upload files and share maps, so its description covers presentation and sharing as well as analysis.